**How do I change the prompt on an existing Claude Code scheduled task and add another trigger? If I close the dialog without saving, is everything undone?**

Open the cloud scheduled task's detail page (the feature is in research preview), open the menu next to its name, and select **Edit**. The **Edit scheduled task** dialog lets you change the name, prompt, repositories, environment, connectors, or any trigger. To add a trigger, click **+** in the **Trigger** row. Click **Save changes** to apply your edits.

There's one exception to the save step. Actions on API tokens, the bearer tokens used to call the task's API trigger, take effect immediately without **Save changes**, so leaving the dialog unsaved doesn't hold them back.